**Q: Does Anthropic's legal team actually look at marketing material before it goes out, or only the big announcements?**

It reviews all of it. According to Anthropic's August 28, 2026 post "How Anthropic employees use Claude Tag," the legal team reviews each blog, landing page, email or any other piece of collateral before it is publicly released. The load is heaviest around launches: in the days leading up to a product launch, the marketing team can queue up dozens of different assets for review on a tight deadline. Those launch assets come on top of all the other marketing collateral already moving through the review queue. The post gives this workload as the background for a Slack channel where Claude Tag, which brings Claude into chat tools, examines marketing assets first.